**Aren't "tools" and "skills" just two names for the same thing? I expected one list in the agent builder.**

They are different, and the Claude Console's builder for Claude Managed Agents (beta) gives each its own field.

The Tools field extends what the agent can do using a pre-built agent toolset and MCP tools. The Skills field attaches skills from your organization's library, which can be Anthropic skills or custom ones.

In practice, go to Tools when you want the pre-built toolset or MCP tools, and go to Skills when you want something from the skills library. The remote MCP servers themselves are added by URL in a third field, MCP servers, where the agent is also authenticated to act on your behalf.